Reviewing a pull request for an HVAC technician's troubleshooting assistant, a senior engineer spots that the beta flag is set only on the call that shrinks the chat. The follow-up calls, which send the signed summary back, omit it.

That omission needs fixing. On-demand compaction, the Claude API feature that returns a summary as a signed `compaction` block, is in beta under the header `compact-2026-09-04`. Two kinds of request need the header: the one that asks for the summary, and each later one whose `messages` include the block. In the Python SDK it is passed through `betas`:

```python
response = client.beta.messages.create(
    model="claude-opus-5-6",
    max_tokens=16000,
    betas=["compact-2026-09-04"],
    messages=history,  # starts with the compaction block
)
```

The summary request uses the same `betas` value and adds `compaction={"type": "summarize"}`.